Asking Claude Opus 5.6 a single question from Java takes two steps with the Anthropic Java SDK: assemble the request, then send it through an `AnthropicClient`. Here the request carries the model id `claude-opus-5-6`, a `maxTokens` value of `16000L`, and one user message. The reply arrives as a `Message`, and the class that holds the request is the non-beta `MessageCreateParams`.

```java
import com.anthropic.models.messages.MessageCreateParams;
import com.anthropic.models.messages.Message;

MessageCreateParams params = MessageCreateParams.builder()
    .model("claude-opus-5-6")
    .maxTokens(16000L)
    .addUserMessage("What is the capital of France?")
    .build();

Message response = client.messages().create(params);
```